**The connector conflict warning in Claude Enterprise custom roles**

The conflict warning on a connector row in a Claude Enterprise custom role lists other roles that grant that connector. It is useful because the most permissive grant wins across a member's roles, so blocking a connector in one role doesn't stop a member who holds another role granting it. When a block seems ineffective, review the listed roles, and also confirm that the member's role is set to "Custom," since custom role permissions apply only to those members.